The `plugin_version` object in the Claude Enterprise Plugins API describes one immutable upload of a plugin's files. Six of its fields mirror the ones a plugin reports for its served version (the version members receive): `display_name`, `description`, `manifest_version`, `content_scan`, `components` and `reach`. On a version object, those values describe that particular version. The object also has `release_notes`, the text supplied with the upload and shown in claude.ai's version history, and `created_by`, which identifies who uploaded it.